**Checking every route handler for one flaw**

Suppose each route handler in a codebase needs the same check, and you want the results verified before you read them. In Claude Code you can ask for that directly:

```text
use a workflow to audit every route handler under src/routes/ for missing authentication checks, and adversarially verify each finding before reporting it
```

Claude turns the request into a dynamic workflow, a JavaScript script that gives every file its own agent, gathers what those agents found, and verifies it. This fan-out-then-verify shape is the pattern called "audit many files for the same issue."